**When budget changes QuickDesign's image model**

A tight budget alone does not move the QuickDesign skill (anthropics/claude-plugins-community) off its default image-edit model. The edit must also be a simple identity-pin, one in which fine print and brand text do not need faithful reproduction. The skill's stated trade-off is that the default, Nano Banana 2 (Gemini 2.5 Flash Image), is slightly more expensive and is better with brand text. Only when both conditions are met does it say to skip Nano Banana 2 and use `seedream-v4.5`.